**Side by side: where the platform changes the rules for Enterprise Frontier Safeguards**

Two rules around Enterprise Frontier Safeguards (EFS), a beta feature, depend on where an organization uses Claude: what switches on Access Transparency, and whether a Business Associate Agreement (BAA) gets in the way.

Access Transparency keeps a record of Anthropic personnel accessing the data that it covers. It switches on for one workspace at a time, and on each platform below it can't be switched off again. The triggers differ:

| Action on a workspace | Claude Models on Google Cloud (Anthropic managed) | Claude Platform | Claude Platform on AWS |
| --- | --- | --- | --- |
| Turn on EFS | Turns it on | Turns it on | Turns it on |
| Attach a customer-managed key | Turns it on | Turns it on | Turns it on |
| Turn off Anthropic Human Review | Turns it on | Turns it on | Not among the triggers |

A single trigger is enough, so attaching a key has the same effect on Access Transparency as turning on EFS.

The table has an exception on all three platforms. When a company offers EFS to its own customers, different Access Transparency rules apply, and they apply only in the organization that carries those customers' traffic. To learn which organizations and workspaces have Access Transparency now, ask the Anthropic account team.

The BAA rule also varies. HIPAA readiness requires a BAA with Anthropic, and that BAA rules out EFS on two other platforms. On Claude Models on Google Cloud (Anthropic managed), a BAA alone is no obstacle to EFS. A company there that has both a BAA and Legacy Zero Data Retention (ZDR) uses EFS in a new organization.